**Helping Anthropic locate a failed federated request in its logs**

Anthropic can find the log entry for a refused or unissued token from two details, one of which is when the request failed. An admin escalating a Claude Tag federated agent access problem (a gateway, AWS role, Google Cloud identity, or authorization server connection that troubleshooting didn't fix) should therefore give the Anthropic account team the time of the failing request and add the time zone. The other detail is the connection name, and no token should accompany either one.